**My teammates try Claude Code once and drift off. Is there a short list of tips I can pin in our channel?**

The Claude Code champion kit, a guide in the Claude Help Center for people helping their team adopt the tool, has a quick-reference sheet meant to be pinned in a channel or shared on its own. It covers the seven techniques that most reliably move someone from a first trial to daily use:

- Provide context with `@file` or `@directory/` references, or pasted errors and logs.
- Press Shift+Tab for plan mode to review changes before edits.
- Run `/init` to generate `CLAUDE.md`, then add your conventions.
- Save a `SKILL.md` in `.claude/skills/<name>/` to reuse a workflow.
- Configure a Stop hook for completion notifications.
- Paste failing tests or stack traces back to Claude.
- Ask for a diff or say "only change X."